**Microsoft 365 connectors for Claude Desktop on third-party inference**

The Microsoft 365 connector lets Claude read an organization's Outlook mail and calendar, OneDrive, SharePoint, and Teams data when Claude Desktop is deployed on third-party inference. The organization registers the connector in its own Microsoft Entra tenant. It comes in two forms. The remote connector is hosted by Anthropic, and the local connector is built into the Claude Desktop app.